A transcript request that fails now may succeed later in the Claude Compliance API. A remote (cloud) session that has not started has no transcript yet, so its messages endpoint gives a 404 while the session is `pending`, meaning still being provisioned. Local sessions, on users' machines, can hit a different and possibly temporary block. While their endpoints are unavailable to the parent organization, each call fails whatever the session ID, and so does the list call. Hold on to queued IDs when that 404 reads `Local sessions are not available.`